**mcp-builder's rules for implementing a tool**

Anthropic's mcp-builder skill, which lives in the anthropics/skills GitHub repository, lists four points for the implementation of each tool in an MCP (Model Context Protocol) server. I/O operations should use async/await. Errors should be handled properly, with actionable messages. Pagination should be supported where it is applicable. Finally, when a modern SDK is in use, the tool should return both text content and structured data.